**Q: Express backend for a Zoom App. Best place to handle Zoom's context header so my routes can see it?**

The partner-built Zoom plugin's Zoom Apps architecture reference (Anthropic's knowledge-work-plugins repository) handles it in Express middleware. `X-Zoom-App-Context` is the encrypted header with user and meeting context that Zoom sends when loading the frontend.

```javascript
app.use((req, res, next) => {
  const contextHeader = req.headers['x-zoom-app-context'];
  if (contextHeader) {
    req.zoomContext = decryptContext(contextHeader, process.env.ZOOM_APP_CLIENT_SECRET);
  }
  next();
});
```

When the header is present, the middleware decrypts it with the client secret in `process.env.ZOOM_APP_CLIENT_SECRET` and stores the result on `req.zoomContext`. Here `decryptContext(header, clientSecret)` is the sample's helper, which performs `aes-256-gcm` decryption and returns parsed JSON. `next()` runs whether or not the header arrived.